**My understanding is that the videos inside a Zoom Events VOD channel have their own scopes, separate from the channel's. Is that correct?**

That is correct, according to the granular OAuth scopes reference in the Zoom plugin in Anthropic's knowledge-work-plugins repository. For videos in a Video On-Demand (VOD) channel, List VOD channel videos uses `zoom_events:read:list_vod_channel_videos`, Add VOD channel videos uses `zoom_events:write:vod_channel_videos`, and Delete VOD channel video uses `zoom_events:delete:vod_channel_videos`. The delete scope ends in the plural `videos` even though the endpoint name says "video".

All three are also listed with an `:admin` variant:

```
zoom_events:read:list_vod_channel_videos:admin
zoom_events:write:vod_channel_videos:admin
zoom_events:delete:vod_channel_videos:admin
```